A wedding photographer collects deposits in two ways: some couples book through her website, and others pay through a link she sends them. When a couple writes to ask whether their deposit arrived, she wants to check through Claude, and she wonders whether both routes are covered.

Paytm Payment Gateway on the Claude marketplace connects a Paytm merchant account to Claude and has tools for both orders and payment links. Its three order tools are `fetch_all_orders`, `fetch_order_status` and `fetch_order_by_transaction_id`. Its two payment link tools are `fetch_payment_links` and `fetch_transactions_by_link_id`.

These five are among the 12 tools that Paytm Payment Gateway provides. Its listing says that users can look up transactions and search payment links through conversation with Claude, with no dashboard switching and no API calls, so the photographer asks her question in ordinary words once her merchant account is connected.